**Consistency, nuance and reliability in complex legal work**

More consistent results over long documents, a better grasp of nuanced instructions and greater reliability where the stakes are high were the improvements one legal technology company saw in Claude Opus 4.7, which it called a step forward in reasoning for complex legal work. The assessment came from Legora, which builds Claude into workflows, safeguards and interfaces for lawyers, and it appears on Anthropic's Claude for legal teams page.